Topaz video upscale (`topaz-video-upscale`) does not add real detail, according to the QuickDesign skill in the claude-plugins-community repository. What it does instead is invent plausible textures from neighborhood context. The skill reports that results vary by subject: faces hold up reasonably, while fine product detail can soften. Engraving and label text are the two examples of such fine detail that it names.